**Guests and Pending invites in a Claude artifact's Share menu**

The Share menu of a Claude artifact lists the people you invited by email (a beta feature on Pro, Max, Ultra, Team, and Enterprise plans). On Team and Enterprise plans they appear under Guests, and on Pro, Max, and Ultra plans they're usually listed right after you. Pending invites holds invitations that haven't been accepted yet; point at one, or move to it with the keyboard, to see when it expires. From this menu you can also change a person's access or remove them, and removal takes their access away right away.